The proxy in a Claude Enterprise MCP tunnel, the component that forwards requests to your MCP server, edits request headers in one direction only as far as forwarding information goes. It takes out `Cookie`, `Forwarded`, `X-Forwarded-*`, `X-Real-IP`, and similar headers. It doesn't add forwarding headers in their place. A server that builds its public URL from forwarding headers therefore needs the tunnel hostname set in its own configuration.